**Q: If a household has a pile of positions that won't resolve, I assume I can exclude them all in one reply and still get the risk numbers. Is that right?**

Yes. The /pre-meeting skill of Claude for Financial Advisors treats any number of positions that the analytics platform's security search returns as `ambiguous` or `none` as one question, not one per position. The count is never a reason to skip the analytics. Claude is told to list the positions together, each with its value, and say what they total. "Leave them all out" is a complete answer, or you can name a proxy (a stand-in security) for any of them. The analytics then run on the rest, with the total visibly adjusted and each excluded position named in the prep doc's Data Note.